Per-thread `list_cost` appears in each Claude Managed Agents thread's own `usage`, alongside a per-thread `active_seconds`. These thread costs are not parts that add up to the session total. The session figure additionally includes session running time, and each figure is rounded independently of the others. Treat the session-level `list_cost` as the authoritative one.